**Five mistaken assumptions about Managed Agents subagents**

Developers new to multiagent sessions in Claude Managed Agents (beta) can carry over expectations from ordinary function calls. In these sessions a coordinator agent delegates to agents on its roster, and each subagent it spawns runs in a child thread of its own.

**"Spawning a subagent blocks until the answer is ready."** The spawn returns immediately. The subagent's report shows up in a later coordinator turn.

**"The `description` field is a note for my teammates."** Its reader is the coordinator, which decides whom to spawn from each roster entry's `name` and `description`. "Helper agent" gives it nothing to act on. "Reads log files and reports errors with timestamps; give it the log paths and a time range" tells it what the agent does well and what to pass in.

**"Twenty roster entries means twenty subagents."** The roster limit of 20 entries, with at most one `self` entry, counts distinct listings. One listed agent can be spawned many times, so a two-entry roster can produce many threads.

**"Idle threads don't count."** The separate limit of 25 child threads per session includes idle ones. Threads are persistent, which lets the coordinator send a follow-up to an earlier subagent. A long session that needs more than 25 must archive the threads that are finished.

**"A subagent with a broader allow-list can reach more of the web than its coordinator."** Domain lists only tighten as they layer. A roster agent's `web_search` and `web_fetch` calls must satisfy its own `allowed_domains` and `blocked_domains`, the lists of every agent that called it, and the coordinator's current lists. The allow-lists are intersected, and the block-lists are merged into a union.